Gabriel builds a language-practice app in Rust and is writing its admin screen, where staff add a record for a learner on Claude Platform, look it up, change it, browse all records and remove one.

The beta client `client.beta().user_profiles()` in the Anthropic Rust SDK has a method for each action. Three of them return a `BetaUserProfile`: `create(UserProfileCreateParams)` sends `POST /v1/user_profiles`, `retrieve(UserProfileRetrieveParams)` sends `GET /v1/user_profiles/{user_profile_id}`, and `update(UserProfileUpdateParams)` sends `POST /v1/user_profiles/{user_profile_id}`. For the browse view, `list(UserProfileListParams)` sends `GET /v1/user_profiles` and returns `Page<BetaUserProfile>`. Removal uses `delete(UserProfileDeleteParams)`, which sends `DELETE /v1/user_profiles/{user_profile_id}` and returns `BetaDeletedUserProfile`.

```rust
// params: UserProfileUpdateParams
client.beta().user_profiles().update(params).await
```

Both `create` and `update` use `POST`. The profile ID in the path tells them apart.